**Q: How long does workspace retention stay at `0` after a self-hosted Claude Managed Agents restore, and is reverting it disruptive?**

Wait until your usual retention limit has passed since the restore; on some older releases, also wait until you upgrade again. Sessions idle for longer then lose `/workspace`, so first reset the idle time of those you unpaused.

Set each noted value in the running release's files. On Docker Compose, if you noted none, remove `CMA_SANDBOX_WORKSPACE_KEEP` from `.env` so the default applies. Applying it with `docker compose up --build -d` stops running sandboxes; use a terminal where that variable, `ANTHROPIC_API_KEY`, `ANTHROPIC_AUTH_TOKEN` and `ANTHROPIC_BASE_URL` aren't set, exporting `COMPOSE_FILE` if the stack uses it.

On Kubernetes, `0` is the default for `dispatcher.retentionDays`, so leave it where you noted none. Apply changes with `helm upgrade` on the sandbox chart.